**Q: Got a report from claude-automation-recommender. Where do the recommended things actually go?**

The report template in the claude-automation-recommender skill (claude-code-setup plugin) names a location for each kind of Claude Code automation. Skills are created at `.claude/skills/[name]/SKILL.md`. Hooks go in `.claude/settings.json`. Subagents live in `.claude/agents/[name].md`. In those paths, `[name]` stands for the name of the skill or agent. The template's MCP server example is context7, a live documentation lookup server, and it gives an install command in place of a path:

```bash
claude mcp add context7
```

Because the skill is read-only, it doesn't create any of these files itself.